The data handling status of Claude Managed Agents (beta) has two parts. Managed Agents is not eligible for zero data retention (ZDR), with self-hosted Managed Agents under Legacy ZDR as the exception, and it is not eligible for HIPAA. The status applies to three endpoints:

* `/v1/agents`
* `/v1/sessions`
* `/v1/environments`